# Pull request: grow the flight lookup into a trip planner

**Summary.** Our Python service calls `client.messages.create` on the Claude API with `claude-opus-5-6`. This change moves it from one strict tool to two. Strict tool use (`"strict": True`) makes Claude's tool inputs follow each `input_schema`.

**Before.** A single validated tool, `search_flights`, had `destination` as a string, `departure_date` as `{"type": "string", "format": "date"}` and `passengers` as an integer `enum` of 1 through 10. It set `"required": ["destination", "departure_date"]` and `"additionalProperties": False`.

**After.** The request carries two definitions, each with its own `"strict": True`. `search_flights` now requires `origin`, `destination` and `departure_date`, and takes an optional `travelers` integer `enum` of 1 to 6. It keeps `"additionalProperties": False`. The added tool is this one:

```python
{
    "name": "search_hotels",
    "strict": True,
    "input_schema": {
        "type": "object",
        "properties": {
            "city": {"type": "string"},
            "check_in": {"type": "string", "format": "date"},
            "guests": {"type": "integer", "enum": [1, 2, 3, 4]},
        },
        "required": ["city", "check_in"],
        "additionalProperties": False,
    },
}
```

**History fix.** The stream handler used to copy every received block into the next request. A strict call can end unfinished after part of it has arrived. Its `tool_use` block then gets no `content_block_stop` event, its input is truncated, and no other block comes after it. The handler now leaves such an open block out of the next request.

**Reviewer focus.** Please simulate a stream in which `search_hotels` delivers `city` and then stops with `max_tokens`. The partial hotel block should not be resent, and neither tool should run, because the stop reason isn't `tool_use`.